Teachers who haven't confirmed that they use Illustrative Mathematics (IM) must get no IM-specific terms, whether in the lesson plan or in the chat. To keep them out, Claude's working notes have to contain zero mentions of IM lesson or activity titles, MLR names (MLR 1–8), "Stronger and Clearer Each Time," "Compare and Connect," "IM" or "Illustrative Mathematics," and any that remain are deleted. This step matches the SKILL.md Copyright guardrail and is called the curriculum-terminology check in the `k12-lesson-plan-creation` skill from anthropics/k12-teacher-skills.